Claude Tag treats Slack group DMs like channels in two respects. First, any restriction an Owner has placed on who can use Claude, whether to people in the Claude organization or, on Enterprise, to specific roles, applies in group DMs too. Second, the work bills to the organization's usage balance, the amount an Owner funds for usage-billed work. Claude Tag is available on Team and Enterprise plans.